Tenants of a coworking space ask a chatbot about the member handbook, and the Python backend base64-encodes the same PDF into every single request so that answers can reference it.

The Files API on Claude Platform removes the repetition. The handbook is uploaded once, and the `id` returned by the upload then serves as the `file_id` in any number of requests that use Claude API citations, the feature that returns the passages supporting each claim:

```python
client = anthropic.Anthropic()

cited_response = client.messages.create(
    model="claude-opus-5-6",
    max_tokens=1024,
    messages=[
        {
            "role": "user",
            "content": [
                {
                    "type": "document",
                    "source": {"type": "file", "file_id": file_id},
                    "title": "Member Handbook",
                    "citations": {"enabled": True},
                },
                {"type": "text", "text": "How do I book a meeting room?"},
            ],
        }
    ],
)
```

Both PDFs and plain text documents can be referenced this way. The PDF needs extractable text, because Claude can't cite images.